**What webhooks exist for vaults? Also, I archived one vault and got a burst of credential events. Bug?**

The burst is expected. Claude Managed Agents (beta) emits a `vault_credential.archived` event for each credential inside a vault when that vault is archived. Deleting a vault likewise emits one `vault_credential.deleted` per underlying credential. Those credential events also fire when a credential is archived or deleted directly.

The full list of vault webhooks has seven types:

- Vaults: `vault.created`, `vault.archived`, `vault.deleted`
- Credentials: `vault_credential.created`, `vault_credential.archived`, `vault_credential.deleted`, `vault_credential.refresh_failed`

As an example, archiving a vault that holds three credentials triggers `vault.archived` plus three `vault_credential.archived` events.